**Q: Beginner question! My Managed Agents event loop in C# calls the tool right inside the `switch`. One tool does a slow export. Is that design okay?**

It works, but it answers one call at a time. With code like this, the loop reads no further events until the tool returns:

```csharp
case BetaManagedAgentsAgentCustomToolUseEvent call when permission == "allow":
    await Run(call); // Run is your function: it executes the tool and sends the result
    break;
```

Here `permission` is `e.EvaluatedPermission?.Raw()` for the current event `e`. An inline approval prompt blocks in the same way while a person decides. Move the slow export, and any approvals, into tasks of their own so that the `await foreach` over `stream.Enumerate()` keeps reading the Claude Managed Agents stream while they finish.